# Design note: identity and credentials in Claude Code 2.1.233 and 2.1.234

Four changes from mid-August 2026 concern who the user is and where that information travels. Each acts at a different layer.

**Instruction layer.** Claude Code 2.1.234 (August 17, 2026) began telling Claude to use the account email only to identify the user. Claude is told not to send the address to unrelated services, with one exception: when the user asks.

**File-access layer.** The same release hardened the remaining pre-approval file accesses against the NTLM credential-leak vector. Five kinds of access began rejecting Windows NT-namespace paths, which have the form `\??\`: remote file reads, session restore, CLAUDE.md includes, workflow scripts and file uploads.

**Session layer.** Remote Control lets phones and claude.ai/code connect to a session running on a computer. In 2.1.234, signing that computer in to another claude.ai account or organization began ending the running Remote Control session within seconds and stating the reason. The old outcome was a misleading HTTP 404 hours afterward.

**Gateway layer.** Version 2.1.233 (August 14, 2026) added `forward_user_identity`, a setting of the Claude apps gateway for Anthropic upstreams. It sends the signed-in user's identity as headers, which lets a proxy behind the gateway attribute spend to each user.

The gateway setting is the only one of the four that sends identity onward, and it is opt-in. It is separate from the email instruction: one configures headers on the gateway, and the other governs what Claude is told about the account email.